Async tool output on the Claude Messages API, meaning the results of a tool that runs in the background, should repeat what identifies the work. This applies to error messages as well as to successful results. Anthropic's Python async tool loop tutorial follows the rule in its slow `run_tests` tool, whose output begins with the name of the package under test. Custom tools need their own equivalent identifier.